**Q: If a surveillance system at an investment firm flags a trade, it's probably a real violation, isn't it?**

Usually it isn't. Anthropic's guide "The AI investment firm" explains that surveillance systems flag trades and messages that might break a rule, and it notes that most of those flags turn out to be false alarms. A flag marks a possible problem and does not establish that a rule was broken. In the workflow the guide describes, Claude reads each flagged trade or message and rates how likely it is to be a real problem, and a compliance officer then decides whether the alert is closed or escalated.